**Four parts of a riv2025 build plan compared by what the agent makes from them**

In anthropics/riv2025-long-horizon-coding-agent-demo, an archived demo from AWS re:Invent 2025, an autonomous agent builds full-stack applications, and `prompts/BUILD_PLAN_TEMPLATE.md` guides the writing of a project's `BUILD_PLAN.md`. For four of the plan's elements, the template says how the agent uses what the author writes.

| Element | What the author supplies | How the template says the agent uses it |
|---|---|---|
| `cdk_stack` | API Gateway (HTTP or REST API), Lambda handlers and routes, tables and GSIs or RDS instances, S3 buckets if needed beyond the preview bucket, IAM roles and policies | It is written out as `infrastructure/lib/{project}-stack.ts` |
| `core_data_entities` | Field names and types, required vs optional fields, relationships, default values, validation rules | It generates schemas, database access patterns, API handlers and UI forms |
| `pages_and_interfaces` | Layout, components, interactions, and empty, loading and error states for every page | It builds exactly what is described |
| `final_integration_test` | 8-12 end-to-end user scenarios | They become its acceptance criteria and guide test writing |

The advice attached to each element differs. For `cdk_stack`, the author must include enough detail to implement the full stack. For `core_data_entities`, the instruction is to be thorough, since four kinds of output derive from the entity definitions. For `pages_and_interfaces`, where interactions include click, drag and keyboard shortcuts, the template warns: "Vague descriptions produce vague UIs." For `final_integration_test`, each scenario needs a description of the workflow, step-by-step actions and the expected outcome at each step.